**A conversation about evaluating a Claude agent that cleans up project folders**

*Ines:* Our agent deletes stale files and logs each deletion to a database. I want an eval before we rewrite its prompt. Can each case just be the user's request?

*Tobias:* Only if that is all the app consumes. Yours runs inside a workspace, so each case should also carry the workspace or a path to the docker image. If requests include a user profile, summarized memory of earlier conversations, a conversation prefix or attachments, those go in too. There's no required schema. The case matches what the entry point takes, meaning the function, endpoint or script that turns input into output.

*Ines:* It also looks up file owners in the live database.

*Tobias:* That's live external state, and it should be noted at the very start. To get reproducible results you need fixtures, which are fixed stand-in data, or a test instance. Which of those you have affects the rest of the design.

*Ines:* Would it be simpler to fake every tool?

*Tobias:* That isn't the first choice. Measure real outcomes through the real entry point whenever you can. If the agent can safely delete files in a disposable workspace and write to a test database, grade what actually happened.

*Ines:* And if we have neither?

*Tobias:* Then stubbing is justified. It applies when a run can't be safe or reproducible, either because tools have real-world side effects such as sending emails, writing to databases or deleting files, or because the state they rely on has since changed. You replace those tools with stubs, optionally replaying canned tool results, and grade the model's tool calls and response text instead of the downstream effect.